**Decision guide: which Claude Code variable works around a gateway `400`**

When an LLM gateway or its upstream provider rejects part of a Claude Code request, a change at the gateway or upstream keeps the feature working. An environment variable is the alternative, and it turns something off.

| Error | Gateway or upstream fix | Variable |
| :- | :- | :- |
| Names `thinking` or the `adaptive` tag (adaptive reasoning) | Upgrade the upstream model build | `CLAUDE_CODE_DISABLE_ADAPTIVE_THINKING=1`, on Opus 4.6 and Sonnet 4.6 |
| `Extra inputs are not permitted` for `context_management`, common when Anthropic-format requests are forwarded to Amazon Bedrock | Forward the field and its beta header | `CLAUDE_CODE_DISABLE_EXPERIMENTAL_BETAS=1` |
| Names a tool schema field such as `strict` or `defer_loading` that arrived without its header | Forward both | `CLAUDE_CODE_DISABLE_EXPERIMENTAL_BETAS=1` |
| `messages.N: system content must contain at least one block` | Forward both | `CLAUDE_CODE_DISABLE_EXPERIMENTAL_BETAS=1` |

For context management, v2.1.304 or later also retries without the pair automatically.

The last row concerns effort set per turn on models such as Opus 5.5, Sonnet 5.5, Haiku 5.5, Fable 5.2 and Fable 5.1. A beta header pairs with `output_config.effort` on `role: "system"` entries, each either a system message or one with empty content. The error arises when the gateway strips the field from an empty entry. The variable stops the field and the empty entries, and it can go in managed settings:

```json
{
  "env": {
    "CLAUDE_CODE_DISABLE_EXPERIMENTAL_BETAS": "1"
  }
}
```

A `400` naming the `output_config` body field offers two choices. `CLAUDE_CODE_DISABLE_EXPERIMENTAL_BETAS=1` removes the structured-output format and task budget settings but not effort. `CLAUDE_CODE_DISABLE_STRUCTURED_OUTPUTS=1`, on v2.1.288 or later, removes the format alone.